Anthropic's Terraform provider shows only part of a Claude Tag channel's configuration. A Slack channel's list of plugins, for example, is not visible in Terraform. Destroying the `anthropic_beta_claude_tag_slack_channel` resource removes the channel and deletes that unseen configuration along with the rest, and the removal can't be undone. Check the channel in claude.ai before deleting the resource block and applying. The provider's Claude Tag resources depend on the Claude Tag API, which is a beta that only Claude Enterprise organizations can use.